A multiplayer game studio has services in many languages: matchmaking in Go, tooling in C#, a forum in PHP, and more. Each team copied a Claude sample that reads an API key, and each now needs to know what to construct to go through the studio's Google Cloud project.

Claude Models on Google Cloud (Anthropic managed), the Claude API run by Anthropic and billed through Google Cloud, has its own SDK client, currently in beta. Its name depends on the language:

| Language | Client |
| --- | --- |
| Python | `AnthropicGoogleCloud` |
| TypeScript | `AnthropicGoogleCloud` |
| C# | `AnthropicGoogleCloudClient` |
| Go | `googlecloud.NewClient()` |
| Java | `GoogleCloudBackend` |
| PHP | `Anthropic\GoogleCloud\Client` |
| Ruby | `Anthropic::GoogleCloudClient` |
| Rust | `google_cloud::Client` |

Each team replaces the sample's import and client constructor. The client then resolves Google credentials and builds the base URL from the project, location, and workspace ID.